`antwork-audit`, a skill in the Antwork plugin for Claude, produces a full audit, health check or scorecard of a social-media presence that is managed through Antwork. The areas that it covers include engagement performance, voice consistency, posting cadence and content quality.